`org_user_deleted` is an activity type in the Claude Compliance API feed (`GET /v1/compliance/activities`) that records a user being removed from an organization. The field `deleted_user_id` is the tagged ID of the member who was removed, e.g. "user_01HX...". The field `deleted_user_email` is that member's email address, when known. Both are optional strings that can be null.